**Finance can see what we spend on Claude Enterprise, but they keep asking what we get for it. How do I show that? Could I use the same reports for staff reviews?**

Two features in Analytics answer the finance question. Smart reports are written by Claude from a sample of a team's sessions, and they show workstreams and types of output with spend attached to each at list price. They are off by default. Surveys are short questions that members answer inside Claude, capturing what they use Claude for and what it is worth to them in their own words.

Don't use them for staff reviews, though: smart reports aren't designed for, and shouldn't be used for, evaluating individual performance or making employment decisions.